**Can a Claude agent kick off its own work every week without me calling the API each time?**

Yes. Claude Managed Agents has a beta feature for this called a scheduled deployment. Once one exists, the agent starts sessions autonomously whenever its recurring cron schedule comes due, so tasks get done on a predictable cadence. A weekly compliance scan is a typical case: you describe the job once, give it a schedule, and each firing opens a new session. You create and manage these objects through the Deployments API, which is part of the Claude API. That same API lets you inspect the deployment's run history.